Claude Code in the cloud is an optional part of setting up Claude Security, the beta vulnerability-scanning feature for Claude Enterprise accounts. When it is enabled, users can run suggested fixes in the cloud. When it is not, they copy a prompt into their own Claude Code instead. One exception applies: a GitHub Enterprise Server instance must already be connected to Claude Code in the cloud before its repositories can be scanned. Organizations that already use Claude Code in the cloud have most of the Claude Security setup finished.